**Can I unstick a hung risk detection check by switching the feature off and back on? That usually works for me with other tools. This is a self-hosted Managed Agents server.**

It won't work here. Turning risk detection off and on doesn't clear a check that never finishes, and the remedy is to wait.

When a self-hosted Claude Managed Agents server crashes during a check, that check blocks new checks until it clears, which happens 20 hours after it started. The clock runs from the check's start time, not from the crash. A check that began at 9:00 AM clears at 5:00 AM the next day. In the meantime, the server log can show `waits for an open run`.